`ZoomVideoSDKRawDataMemoryModeHeap` is the memory mode value that the video-sdk/linux skill says to use, always, for raw data in the Zoom Video SDK for Linux. That skill belongs to the partner-built Zoom plugin in Anthropic's `anthropics/knowledge-work-plugins` repository, and it counts heap mode among its key learnings. The value is assigned to a raw data memory mode field of the initialization parameters, shown here for video:

```cpp
init_params.videoRawDataMemoryMode = ZoomVideoSDKRawDataMemoryModeHeap;
```